Priya works on a small web team and has been asked to show her manager what a browser chat window backed by an AI agent could look like. She knows React and Express well, but she does not want to spend a week wiring a front end to a server before she has anything to show.

The Simple Chat App, found under `simple-chatapp` in the anthropics/claude-agent-sdk-demos repository, fits this need. It is a demo chat application built on the Claude Agent SDK, with a React frontend and an Express backend, so it uses the stack she already works in. She can run it and read how the pieces connect.

Priya should present it as a demonstration only. The Simple Chat App is an example app and is not ready for production: chats live in memory, and there is no authentication.